A solo founder likes to talk through coding problems out loud while walking to her coworking space, and typing long prompts on a phone slows her down. She pays for the Claude Pro plan and wonders whether she can speak with Claude Code instead.

Voice calls in Claude Code fit this need. They are offered in three places: Desktop, claude.ai/code, and mobile cloud sessions, the last of which suits her phone. Signed in with a claude.ai account, she can use voice calls on Pro, and they are also available on Max, Ultra, and Team.

Enterprise is the exception. Voice calls are not available on the Enterprise plan, so a friend whose employer provides Claude Code through an Enterprise organization can't use them on that account in Desktop, claude.ai/code, or mobile cloud sessions.